Hannah runs a market-research tool in which a lead Claude agent hands briefs to helper agents. She added "please be quick" to the lead's prompt, then realized that the helpers' briefs said nothing about speed.

The Claude Cookbook's Python notebook on multi-agent teams under latency pressure uses one fixed sentence, stored as `TIME_MATTERS`, and gives it to everyone:

"Time matters here: do not spend time that can be avoided, and the earlier a correct result is obtained, the better."

With pressure switched on, the sentence goes at the end of the lead's task prompt and at the end of every helper's brief:

```python
time_matters = TIME_MATTERS if latency_pressure else ""
# lead:   task=question + time_matters
# helper: task=f"{args['base_instruction']}\n\n{brief}".strip() + time_matters
```

It works alongside a shared elapsed-time line shown before every turn. The default model is `claude-fable-5-1`, and the approach is not fully tested on Claude Opus 5 and earlier.